A campaigns manager at a charity notices that her staff publish a big study each year and then have nothing left for promoting it. Audience Strategies described the same pattern from the period before it adopted Claude. To produce the annual "State of Electronic Music" report for UK policymakers, its researchers handled dozens of interviews and hundreds of thousands of words manually. Founder David Boyle said in Anthropic's case study: "Our past approach required hundreds of hours of work, making it hard to justify commercially despite the report's importance." He also named the cost that came afterward: "By the end of the report creation process, we lacked the energy for the crucial advocacy phase after publication, limiting its impact." In his account the manual workload hurt both the business case and the report's reach.